In every variant directory, `results.jsonl` supplies the claude-api skill's eval report builder with per-case scores, performance metrics and tags. A variant is one version of the Claude app under evaluation, kept in a directory called `baseline` or `v<N>`. The requirement applies equally to the baseline and to later variants such as `v1` or `v2`. If a directory lacks `results.jsonl`, the report has no data for that variant.